Twelve prompt revisions in, the maker of a bedtime-story app on Claude still cannot say whether version twelve beats version one. There are no test prompts and no score, only impressions from reading a few stories after each edit.

Two flows address this, and their order is fixed. `/claude-api build-eval` comes first and yields an eval script along with a baseline number. `/claude-api hillclimb` comes second: it runs that eval, reads the failures, changes the code or prompts and repeats.

If `hillclimb` is started with no eval, it stops at its first step and routes the developer to `build-eval`, because iterating with nothing to measure against is just editing and hoping. The story app's maker runs `/claude-api build-eval` now and returns to `/claude-api hillclimb` once both the script and the baseline exist.